# Questions and Answers: How Agents Reason and How to Follow It

These answers draw on Anthropic's guide "Building Effective AI Agents," whose single-agent illustration is a hypothetical research agent running on Claude, with no model version specified.

**What stages does the example agent pass through?**
There are eight, in this order: user query, initial analysis, skills in action, task decomposition and planning, parallel tool execution, iterative analysis and refinement, data synthesis and correlation, and result generation.

**Does the agent work out its method from scratch?**
No. It relies on Skills, which are modular packages of specialized knowledge and workflows. Research methodology skills direct systematic literature review, data correlation skills offer frameworks for finding meaningful patterns, and business intelligence skills tie insights to organizational priorities. The guide credits them with better accuracy and efficiency, since proven frameworks replace reasoning from first principles.

**What happens when the first results are incomplete?**
Claude uses the think tool, its means of deeper analysis between actions, to identify what is missing, then issues refined web and SQL queries. It returns to the think tool to cross-reference and synthesize the data.

**How does the final answer take earlier steps into account?**
Extended context capabilities maintain the full conversation context while Claude produces consolidated results.

**What changes when several agents share the reasoning?**
The guide says observability becomes even more critical in multi-agent systems. Agents decide dynamically and are non-deterministic between runs, so traditional debugging fails. Tracing should record decision patterns and interaction structures, not only what each agent did. Where teams cannot see how agents communicate, delegate and synthesize results, emergent behaviors become nearly impossible to debug.